A team on Claude Platform on AWS that wants cheaper retries after refusals can check support by model family. The supported set holds Sonnet versions 5.6 and 5.5, Opus versions 5.6, 5.5 and 5, and Fable versions 5.2, 5.1 and 5. Claude Mythos 5.2 and Claude Mythos 5.1, which are supported on the Claude API, are absent here. These are the models for the fallback credit beta on the Messages API.